Provider drivers are ready-made classes that operate a browser or desktop for Anthropic's beta browser and computer toolsets in the Python and TypeScript SDKs. Using one is the quickest route to a working agent. Import the driver class from the provider's package, configure it as the provider's docs describe, and the remaining agent code is a few lines. The package and class below are made up, so replace them with a real provider's names.

```python
from anthropic import Anthropic
from example_browser_provider import ExampleBrowser  # made-up provider

client = Anthropic()
with ExampleBrowser() as browser:
    runner = client.beta.messages.tool_runner(
        model="claude-opus-5-6",
        max_tokens=1024,
        tools=[browser],
        messages=[
            {"role": "user", "content": "Open example.com and tell me its heading."}
        ],
    )
    for message in runner:
        print(message)
```